Imagine that a bucket held by a platform's customer fails its daily check. The repair happens in the customer's cloud account, yet the customer usually isn't the one Anthropic writes to. The same mismatch occurs when a customer's key is revoked or disabled. A platform offering Enterprise Frontier Safeguards (EFS) closes the gap by relaying the news to whichever customer holds the key or bucket, because Anthropic's failure email usually goes to the platform's organization.